**Looking up when one person is on call in PagerDuty**

To learn when a specific PagerDuty user is on call, filter the on-call listing rather than looking under the user's own path. Supply the person's ID in `user_ids[]`, bound the period with `since` and `until`, and restrict to chosen policies with `escalation_policy_ids[]`. Anthropic's claude-tag-plugins repository notes in its pagerduty-api skill that no `/users/{id}/oncalls` path is available, so the request goes to `GET /oncalls`:

```
GET /oncalls?user_ids[]={id}
```